**How to Connect Claude to Roam Research and Review Its Edits**

The Roam Research connector in the Claude marketplace on claude.com gives Claude the ability to read, search and write directly in chosen graphs of Roam Research, the outliner-based, networked note-taking tool. These steps cover setup and ongoing oversight.

1. **Add the connector.** Setup begins by adding the Roam Research connector.
2. **Sign in to Roam.** The Roam sign-in comes next.
3. **Pick the graphs.** Select the graph or graphs that Claude should use. You also choose the access level that each graph gets.
4. **Ask for changes.** Through the connector, Claude can create and edit pages, blocks and daily-note entries. Adding comments and reorganizing blocks are supported as well, and Claude can append or capture information to your encrypted graphs.
5. **Check what Claude changed.** Look for the "(AI)" author in your graph. Every change that Claude makes through the connector is attributed to this distinct author, which the listing says keeps AI edits easy to find and review.
6. **Revise access when you want to.** You can adjust a graph's access, or disconnect the graph, at any time.

The first three steps are all that the listing gives for getting started. The last two are the controls that remain with you afterward: the "(AI)" attribution shows which changes came from Claude, and the per-graph access setting stays open to change.